`max_items` is an optional number accepted by the `anthropic_beta_memories` data source, which the Anthropic Terraform provider offers for listing the memories in a memory store. It sets the maximum number of items to fetch. If `max_items` is unset, or if it is 0, the data source fetches all items. This configuration fetches no more than 50.

```hcl
data "anthropic_beta_memories" "example" {
  memory_store_id = "memstore_..."
  max_items       = 50
}
```